Retrying a stop request on a Claude Managed Agents dream is harmless when the first request already succeeded, since a repeat on a `canceled` dream changes nothing. A dream (research preview) is an asynchronous memory curation job, so it might finish on its own before the request arrives. In that case, with the dream `completed` or `failed`, the response is a 400. Only a `pending` or `running` dream actually changes state, and it becomes `canceled` right away. The Python SDK method that sends the request is `client.beta.dreams.cancel`:

```python
client.beta.dreams.cancel(dream.id)
```